**Q: I'm new here and barely know anyone. Someone mentioned a people-finder agent in the Glean plugin for Claude, but I figure it only helps if I already have a name to look up?**

You don't need to start from a name. The `people-finder` agent finds people by role, by expertise, by activity or by organizational relationship. To do that it uses employee search together with activity signals. A newcomer could look for the person who holds a certain role, or for someone with expertise in a subject, without knowing who that person is. It is one of the six agents included in the Glean plugin for Claude.